**Reference card: background compaction on the Messages API (beta)**

**Purpose.** Obtain a conversation summary, called a compaction block, without pausing the conversation.

**Beta header.** `compact-2026-09-04`.

**Platforms, all in beta.** The feature is offered on the Claude API, Claude Platform on AWS, Microsoft Foundry, Claude Models on Google Cloud (Google managed) and Amazon Bedrock. With Amazon Bedrock `bedrock-runtime`, call the InvokeModel API and place the beta in the request body.

**Models.** Support covers Claude Fable 5.2, 5.1 and 5; Claude Mythos 5.2, 5.1, 5 and Mythos Preview; Claude Opus 5.6, 5.5, 5, 4.8, 4.7 and 4.6; Claude Sonnet 5.6, 5.5, 5 and 4.6; and Claude Haiku 5.5. The Claude API carries all of these, while Amazon Bedrock carries a subset.

**Sequence.**
1. Submit the compaction request with the current history and remember its message count.
2. Carry on with the full history, appending each new turn.
3. Once a response has `stop_reason` `"compaction"`, remove exactly the submitted messages from the front and insert the returned message there.
4. Use the swapped history on the very next request.

**Starting the request in Python.** The call is an ordinary beta Messages call, launched with the language's own concurrency tool so that the program can take the next turn without waiting. Here `history` is the message list and `SYSTEM` is the conversation's system prompt.

```python
from concurrent.futures import ThreadPoolExecutor

import anthropic

client = anthropic.Anthropic()
executor = ThreadPoolExecutor(max_workers=1)

sent = len(history)
pending = executor.submit(
    client.beta.messages.create,
    model="claude-opus-5-6",
    max_tokens=16000,
    system=SYSTEM,
    betas=["compact-2026-09-04"],
    messages=history.copy(),
    compaction={"type": "summarize"},
)
```

The value of `sent` is the count that step 3 needs, and the request receives a copy of the history while the original list keeps growing.